The ShipBob connector for Claude comes with three example uses in ShipBob's marketplace listing. The first is spotting SKUs (stock keeping units) that are about to stock out. The second is investigating orders in exception. The third is pulling transit breakdowns of last week's shipments. The connector gives Claude live access to the orders, inventory, products and shipments on the merchant's account.